Some Claude Enterprise MCP tunnel installs leave certificate upkeep entirely to you: you choose when the server certificate and its certificate authority (CA) expire, you renew the certificate in time, and you swap out the CA in time. There is no automatic renewal to verify in this arrangement. It is the **Your own server certificate** option, and any install made with `kubectl apply` uses it without exception.